**Why did Vega pick Claude, and how did it decide what quality level was good enough?**

The deciding factor for Vega, the agentic cyber defense startup, was the range of models in the Claude family. CTO Eli Rozen put it this way: "Claude gives us the ability to work within a single model family and apply the right level of intelligence exactly where it's needed across Haiku, Sonnet, and Opus." On quality, Vega started at the top. It established its accuracy baseline with the most capable Claude model, and from there it worked backward, optimizing for cost and efficiency without losing quality.